**Q: I'm on a Windows laptop. I heard Claude can control your screen, so I assumed the Claude Code CLI would do it anywhere I have a terminal. Am I wrong?**

Yes, for the CLI. Computer use, the feature that lets Claude open apps, click, type, and see your screen, has two requirements in the Claude Code CLI: macOS 14 or later, and an interactive session. Windows doesn't meet the first, and neither does a Mac running an older macOS. A non-interactive run doesn't meet the second.

Windows users have another route. Computer use also exists separately in the Desktop app, which supports both macOS and Windows. For the CLI version on a qualifying Mac, you also need a Pro, Max, or Ultra plan, or a Team or Enterprise plan, where the feature is in public beta.